**I clicked "Skip for now" on that "Pick up where you left off in Claude for Government Web" banner in Claude Desktop. A coworker says it's gone for good now. Did I miss my chance?**

You didn't. Your coworker is describing Claude Desktop versions earlier than 2.16120.0, which hide the banner permanently after a single skip. On 2.16120.0 and later, clicking **Skip for now** or closing the home screen banner lets it return a few days later. It can keep returning until you run the import or have skipped it a few times.

The banner is only a shortcut anyway. Its **Start import** button opens the **Import & export** page in **Settings**, and you can go there directly and click **Import…** whenever you want to copy your web app data.